# Questions and Answers: Trusting What Runs with the Anthropic Terraform Provider

**Which source address should a configuration use?**
Use `anthropics/anthropic`. It is the only official source address for the Anthropic Terraform provider.

**What is the risk of a different address?**
Providers run with access to your Anthropic credentials. One installed from any address other than the official one could read those credentials.

**Is the provider the only thing that can reach the credentials?**
No. According to the provider's documentation, provisioners, `external` data sources, and other providers can also read Anthropic credentials, both from the environment and from `~/.config/anthropic`. For that reason, the docs tell users to run only configurations and modules that they trust.

**How can the reach of a credential be limited?**
The docs recommend least privilege: prefer workload identity federation, or a key that is scoped to one workspace.

**What if the work needs an organization-level credential?**
Three habits then apply. Pin the version of every module, commit `.terraform.lock.hcl`, and review changes to both the module versions and that file.

**How stable is the provider?**
It is in public beta, and Anthropic calls it pre-release software. Anthropic says that there may be breaking changes that require updates to your configuration as development continues.

**Which terms govern its use, and where does feedback go?**
The provider is offered under your agreement with Anthropic, such as the Commercial Terms of Service, and the Beta Services section of the Service Specific Terms. Feedback is filed as an issue in the GitHub repository `anthropics/terraform-provider-anthropic`.